**New to the Claude API and building a back-and-forth chat app. What's the simplest sensible way to cache the conversation?**

Start with automatic caching: add a `cache_control` field at the top level of each request, on a model and platform that supports it.

```json
"cache_control": {"type": "ephemeral"}
```

Prompt caching reuses a matching prefix of the prompt, up to a marked point called a breakpoint. The standard multi-turn pattern puts that breakpoint on the last content block of the newest turn, so the following request reuses the whole earlier conversation. Done manually, your code has to manage that marker on every turn. Automatic caching delivers the same placement and moves the breakpoint forward for you, which makes it the right default for multi-turn conversations.